A spectacular jump in an eval score for a Claude-powered app can come from nothing more than confusing a mean with a sum, or a similar aggregation slip. Such phantom wins pass unnoticed when the reported figure is copied from a manifest's aggregate field. The defense, required before iterating on the app against the eval, is to rebuild the headline figure yourself from the raw per-case values, which are stored in `results.jsonl`.